**Markdown compared with reStructuredText in Anthropic SDK for Python docstrings**

Most of the Anthropic SDK for Python is generated from an OpenAPI spec, and the generated docstrings are taken from that spec's Markdown descriptions. To match them, the repository's CLAUDE.md guide has contributors write docstrings and comments in Markdown. reStructuredText, abbreviated reST, is the markup that the guide tells them not to write.

| Purpose | Markdown form the guide asks for | reST form the guide rules out |
|---|---|---|
| Identifiers and literals | Single backticks | Double-backtick literals, and roles such as `:class:`, `:func:` and `:meth:` |
| Arguments | An `Args:` heading | `:param x:` fields |

The guide also puts examples in fenced code blocks and writes links as `[text](url)`, and it rules out reST directives such as `.. warning::`.

Existing reST is handled conservatively. A contributor who is already editing a docstring converts the reST found in it. Other docstrings are left as they are, because the guide says "Don't churn the rest."

Links carry a second rule, about their target. When a docstring sends users elsewhere, it points at a docs page or at a file's GitHub URL. Mentioning a bare repository file name, such as `tools.md`, is not accepted in place of a link.

The Markdown rule applies to comments as well, although the guide expects few of them. Its default is to write no comment and to look for a clearer name first. A comment that is needed explains a non-obvious why in one or two lines.